`ZCC_SCHEDULED_CALLBACK_API_KEY` is one of the standard `.env` keys in the Zoom plugin's reference for Zoom Contact Center. It is required for scheduled callback flows, where it provides callback scheduling authorization. Its value is found in the Contact Center campaign/flow callback configuration. The Zoom plugin sits under `partner-built/zoom-plugin` in Anthropic's knowledge-work-plugins repository on GitHub.